A podcast-editing product has run agent sessions on Kubernetes for weeks, with finished show notes still in their working folders. The team now wants an outbound proxy in front of those machines.

With self-hosted Claude Managed Agents, sandboxes created before the egress gateway (`cma-egress`) is enabled can't start their workers afterward, so all of them must go. This permanently deletes the `/workspace` files of every session in the environment, finished ones included. Copy the show notes out first, then run:

```bash
kubectl -n cma scale deployment cma-dispatcher --replicas=0
kubectl -n cma delete sandboxwarmpools --all
kubectl -n cma delete sandboxclaims --all
```

On Google Kubernetes Engine (GKE), also run `kubectl -n cma delete sandboxes --all`. Repeat `kubectl -n cma get sandboxes,pods,pvc` until it finds nothing. The later `helm upgrade` for the sandboxes' side starts the dispatcher again. An environment that has run no sessions skips this step.